**On-demand compaction and its background form**

On-demand compaction, in the Claude Messages API, swaps a conversation's earlier messages for a summary that Claude writes when your application requests one. Background compaction is a variant: the conversation proceeds on its full history while the compaction request runs, and the summary is swapped in on arrival. Threshold compaction differs by being automatic, with the API summarizing older context inside the request once the conversation hits a token threshold.